A developer who wants to know what Claude costs when it is called through Amazon Bedrock should look at the prices that AWS publishes. This is the question to settle when budgeting an application that sends `InvokeModel` or `Converse` requests to Claude on the `bedrock-runtime` endpoint. AWS puts that information at https://aws.amazon.com/bedrock/pricing/, the Amazon Bedrock pricing page.